`tool_uses_per_second` is the one limiter type that Set Workspace Rate Limits can set on a `web_search` group in Claude Platform's Rate Limits API. Clearing an override, done by sending a `value` of `null`, has looser rules. Any of the settable limiter types can be cleared on any `model_group`, `web_search`, or `batch` group. Setting workspace rate limits is not available on Claude Platform on AWS.